**Q: Right now I read the token usage off the response after each Claude call. I figured that's the only way to learn a prompt's size. True?**

There is a way to measure it beforehand. Anthropic's Python SDK has `client.messages.count_tokens(...)`, which counts the tokens of a request before you send it. Give it the model, the messages and the system prompt you plan to use, then read `input_tokens` on the result:

```python
import anthropic

client = anthropic.Anthropic()

system = "You are a code reviewer."
messages = [{"role": "user", "content": "Review this function"}]

count_response = client.messages.count_tokens(
    model="claude-opus-5-6",
    messages=messages,
    system=system
)
print(count_response.input_tokens)
```

With that number in hand, your code can estimate the input cost and decide whether to go ahead with `client.messages.create(...)`.